**Q: I thought Anthropic's folder in our bucket was completely hands-off, but someone on my team is writing files there. Who's right?**

It depends on where the files land. In a Google Cloud bucket used for customer-owned storage with Enterprise Frontier Safeguards (beta), the folder named after your Anthropic organization ID has exactly one place for your own uploads. Your team's response files go under `review-responses/` inside that folder.

If your teammate is putting response files there, that's allowed. Anything else isn't: apart from those files, don't add, change, move or delete objects in the organization ID folder. Tampering with the setup can lose data or end Anthropic's access to the bucket.